**Test plan: catching "supported, except" cases in a multi-cloud Claude client**

A feature can be generally available (GA) on a platform and still fail for one endpoint, deployment or organization type. These integration tests target such cases.

| Test | Where | Expected result |
|---|---|---|
| Top-level `cache_control` (automatic prompt caching) | Amazon Bedrock `bedrock-runtime` | 400, so the client must set explicit cache breakpoints |
| Tool search | `bedrock-runtime` | Works through InvokeModel, unavailable through Converse |
| `eager_input_streaming` (fine-grained tool streaming) | Older Bedrock deployments: Opus 4.5/4.6, Sonnet 4.0/4.5, Haiku 4.5 | A 400 has been returned |
| Code execution, Agent Skills (Messages API), programmatic tool calling, Files API | Microsoft Foundry, Hosted on Azure | 400 |
| The same four features | Foundry, Hosted on Anthropic | Supported |
| Web tools | Foundry, Hosted on Azure | Basic `web_search_20250305` and `web_fetch_20250910` only |

The streaming row needs a live probe per deployment. Fine-grained tool streaming is GA on all five Claude platforms and the field is documented for all Bedrock models, so the documentation alone does not predict the failure.

Foundry's rows require two fixtures, one per hosting option. A pass on Hosted on Anthropic says nothing about Hosted on Azure.

Two further rules belong in unit tests of the request builder. Both concern features that are otherwise GA on the Claude API, Claude Platform on AWS, Bedrock, Vertex AI and Foundry.

1. When the organization is a CMEK (customer-managed encryption keys) organization and the model is a Claude Fable or Claude Mythos model, the builder requests neither structured outputs nor strict tool use.
2. The builder treats only custom tools as eligible to be async tools.